**Why does my hook miss nested `src` folders?**

*Our monorepo has `src` at the top level and again inside every package. My Claude Code hook uses `"if": "Edit(src/**)"`, and I thought that covered any folder called `src`. Edits in `packages/api/src` never trigger it, though.*

In a hook's `if` condition for a file tool, a pattern shaped like `dir/**` is tied to the working directory. `"Edit(src/**)"` therefore matches only the `src` directory that sits in the working directory, along with the files under it. Your package-level folders fall outside that.

Prefix the name with `**/` to match a directory named `src` at any depth:

```json
{
  "type": "command",
  "if": "Edit(**/src/**)",
  "command": "/path/to/lint-check.sh"
}
```

Place this handler under an event that evaluates `if`, such as `PostToolUse`.